A venue booker is deciding whether to offer a headline slot to a touring band, and she asks what she can look up about a performer from within Claude. The Viberate music data plugin in the Claude marketplace has eight tools whose names start with `get_artist`:

- `get_artist_audience`
- `get_artist_chart`
- `get_artist_details`
- `get_artist_events`
- `get_artist_metrics`
- `get_artist_spotify_playlists`
- `get_artist_top_tracks_by_channel`
- `get_artist_tracks`

Their names point to audience, chart, details, events, metrics, Spotify playlists, top tracks by channel and tracks. For a booking decision, `get_artist_audience` and `get_artist_events` are the names closest to her question. This is the largest group among the plugin's tools, and a separate tool, `search_artists`, sits alongside it.